**Budget checkpoints: model requests and async tool calls**

The budget check in Claude Managed Agents (beta) compares a session's consumed list cost, its spend at public list rates, with the cap before every model request. Sessions with async tools are checked before each tool call as well, and new calls do not run once the cap is reached. Work that is already open in such a session, including a call you allow at the cap, can add to list cost until it ends.